**I called the Claude Admin API's cost endpoint and got nested JSON instead of one figure per day. How is the response laid out, and how do I flatten it?**

A `cost_report` response has a `data` list of time buckets, each covering one day. Every bucket carries a `starting_at` timestamp and a `results` list. A day's cost is the sum of `amount` across all results in its bucket. The Claude Cookbook example takes the date from the first 10 characters of the timestamp. In Python, with `response` as the parsed JSON:

```python
for bucket in response["data"]:
    date = bucket["starting_at"][:10]
    bucket_cost = 0
    for result in bucket["results"]:
        amount = result.get("amount", 0)
        if isinstance(amount, str):
            try:
                amount = float(amount)
            except (ValueError, TypeError):
                amount = 0
        bucket_cost += amount
    print(date, bucket_cost / 100)
```

The conversion is there because `amount` may be a string, and the division turns minor units into dollars.